A team lead writing an internal Claude Code guide needs to list the approval modes from strictest to loosest. He isn't sure whether `auto` sits above or below `acceptEdits`.

Claude Code ranks permission modes from least to most permissive in four tiers:

1. plan
2. Manual and `dontAsk`
3. `acceptEdits` and auto, which each count as more permissive than the other
4. `bypassPermissions`

The ranking matters in agent view, the research preview for managing background sessions. When a session is dispatched from a view opened with `←`, Claude Code refuses a `defaultMode` in the project's `.claude/settings.json` or `.claude/settings.local.json` that is more permissive than the originating session's mode. Under the third tier's rule, a project's `acceptEdits` is refused even when the originating session was in auto mode, so the new session takes auto from that session.